A novelist named Beatrix set evening quiet hours and break reminders in Claude to protect her writing routine. She now wants to stop the monthly look at her usage, and fears that her schedule and drafting chats will disappear with it.

They won't. Claude's monthly recap (Reflect), available on Free, Pro, Max and Ultra plans, is turned off by switching off **Generate memory from chats** in **Settings > Your Claude** (**Settings > Memory** in the older Settings layout). Doing so doesn't affect chat history. It also leaves alone any break reminders or quiet hours already set in **Settings > Wellbeing** (**Settings > Time and focus** in the older Settings layout).

One more thing carries on unchanged: the time she has Claude open is still recorded after the recap is off.